**Two Anthropic publications, two different SWE-bench Pro scores for Claude Opus 5.5. Is one of them wrong?**

Neither has to be, because they measure different things. The cost and score figures in Anthropic's cost-versus-intelligence comparisons come from a 482-problem subset of SWE-bench Pro, selected for compatibility with Anthropic's evaluation harness. The Claude Opus 5.5 and Claude Sonnet 5.5 runs are counted over 478 of those problems.

The Claude Opus 5.5 system card reports runs at `max` effort, on a different problem set, so its results can't be compared with the subset figures. The public SWE-bench Pro leaderboard isn't comparable to the subset scores either. Use the subset numbers to compare Claude models and effort settings with one another.